**If I don't tell the mcp-builder `evaluation.py` script how to connect, it assumes a local stdio server, right?**

Yes. In the mcp-builder skill from Anthropic's anthropics/skills repository, `scripts/evaluation.py` chooses the transport, meaning the way it communicates with the MCP server, through `-t` or its long form `--transport`. The flag accepts `stdio`, `sse` or `http`, and the default is `stdio`. With stdio, the script launches and manages the server process itself, so you should not run the server manually. With `sse` or `http`, you must start the server separately first and then name the transport:

```bash
python scripts/evaluation.py \
  -t http \
  -u https://example.com/mcp \
  -H "Authorization: Bearer token123" \
  evaluation.xml
```